Finding a company process or policy, checking the responsibilities attached to a role, and seeing who has finished their training are all tasks that can be done from Claude. The results are limited to what the person asking is permitted to access in Trainual. The Claude marketplace plugin that supports these searches and the view of training completion is the Trainual plugin.